An event log from a Claude Managed Agents (beta) session can show an incoming message on the primary thread with no outgoing message or tool call that requested it. Around it sit lifecycle events for a new thread, starting with `session.thread_created` and `session.thread_status_running`, and the message itself is an `agent.thread_message_received`. When the sender is `anthropic.advisor`, nothing is missing from the log. This is an advisor consultation, a mid-turn request for guidance that never emits `agent.tool_use` or `agent.thread_message_sent`.